**Would exempting the MCP tunnel client from TLS interception open a hole for every other machine on our network?**

It doesn't have to, provided you scope the rule by source. For a Claude Enterprise MCP tunnel behind a TLS-intercepting forward proxy, exempting the tunnel client means excluding two hostnames from interception: `elm.relay.anthropic.com` and `maple.relay.anthropic.com`.

Apply that exemption only to the tunnel stack's egress addresses. Inspection and Tenant Restrictions then continue to cover other machines. If you use Tenant Restrictions, the exemption must also stop at those relay hostnames: `api.anthropic.com` stays under interception, and the organization that owns the tunnel goes in the Tenant Restrictions list.